**A coworker told me older Claude models on `bedrock-runtime` flat out can't do thinking titles. True?**

That overstates it. On the Amazon Bedrock `bedrock-runtime` endpoint, thinking titles (short status lines streamed while Claude thinks) are listed as beta on the Messages API for Claude Opus 4.6, Claude Opus 4.5, Claude Sonnet 4.6 and Claude Haiku 4.5. The catch your coworker probably ran into is real, though: these Claude 4.6 and earlier models might refuse the `thinking-display-titles-2026-12-01` beta header and return a 400 error.

Plan for that possibility in your code. If the 400 comes back, leave the header off and choose another value for `thinking.display`. Removing only the header won't help, because `"titles"` without the beta header is itself a 400 error.